**Can I shorten the lifecycle rules on our Google Cloud Storage bucket for EFS?**

*Objects vanish after about a month, and I'd like them gone in two weeks to keep the bucket small. Also, what's removing them?*

Leave the rules alone. In a customer-owned Google Cloud Storage bucket for Enterprise Frontier Safeguards (EFS, beta), the bucket's own lifecycle rules do the removing. They delete each object of Sealed Safety Data after it's 28 days old, which is the roughly one-month pattern you noticed.

Those rules must not be changed, whether you'd like a shorter period or a longer one. The 28-day figure is specific to Google Cloud Storage, and Amazon S3 buckets for EFS remove data differently.